To draw its morning report, a translation-review tool for board-game rulebooks downloads every session and every event from Claude Managed Agents, then throws most of them away in a loop. The report needs only sessions in a given state and certain kinds of event from the previous night.

The platform can do that narrowing. As of May 6, 2026, Claude Managed Agents (Anthropic's managed agent harness, in beta) supported additional filtering and sorting options:

- Sessions could be filtered by **status**.
- Events could be filtered by **type**.
- Events could be filtered by **creation time**.

The developer requests sessions by status, then requests events by type and by creation time to cover the overnight period, and removes the discard loop. These calls carry the `managed-agents-2026-04-01` beta header, which all Managed Agents endpoints require.